# Change Request: Connect the Platform Bucket for EFS

**Summary.** Connect our company's own storage bucket as step 3 of the setup for offering Enterprise Frontier Safeguards (EFS) to customers on Claude Platform.

**Why it is needed.** Safety Cases for requests that carry a user profile ID reach us only when we have a bucket that can receive Transcripts and Safety Cases. Reviewers should note what Transcripts are: readable copies of prompts and responses.

**Implementer.** An Organization Admin, working in the organization that carries our customers' traffic. The setup is done a single time.

**Method considered.** Two routes exist, and each also requires the customer-owned storage setup in our cloud account.

| Route | How it runs |
| --- | --- |
| Claude Console | Data retention page with **Organization** selected, then **Storage destinations** and **Connect storage** |
| Admin API | The Admin API steps for customer-owned storage |

**Method chosen.** Admin API.

**Settings for the implementer.**

- Authenticate with a credential from "Authenticate your requests". The credential for onboarding calls is the wrong one for this work.
- Register the bucket without sending a user profile ID.
- We use a customer-managed key, so create it and validate it, then end the change before the attach step.

**Ordering risk.** Some EFS settings can't be undone, which is why the setup steps run in a fixed order. This change goes ahead only after the EFS terms are accepted and access is checked, and it leaves creation of the EFS workspace to a later change.

**Done when.** The bucket is registered with no user profile ID, and the key is validated and still unattached.